Artifacts vanishing from a Claude profile, public artifact links that may no longer open, and no way to add or update artifacts are all effects of one plan change. In that state the owner can delete a name, bio, links, or collections but not create or edit them, and can switch the profile to private. Think before going private, because returning to public needs Pro, Max, or Ultra. This is how Claude profiles, a beta feature created on Ultra plans, behave after a downgrade to the Free plan.